**`limit` and `page` on List Connector Requests**

`limit` and `page` are the pagination parameters of List Connector Requests (`GET /v1/organizations/connector_requests`) in the Claude API's Connectors API, a beta for Claude Enterprise organizations only. `limit` sets the page size, with a default of 20, a minimum of 1 and a maximum of 100. `page` takes an opaque cursor copied from a previous response's `next_page`. Each response holds `data`, an array of Connector Requests (members' grouped requests for a connector in claude.ai's directory), and `next_page`, which is a string or null.